**Q: New PM here. What usually causes a product roadmap to change? I'm reading the roadmap-update skill in Anthropic's product-management plugin and want the short list.**

That skill names six common triggers for roadmap changes:

1. Leadership sets a new strategic priority.
2. Customer feedback or research changes priorities.
3. A technical discovery changes estimates.
4. A dependency owned by another team slips.
5. Resources change: the team grows or shrinks, or a key person leaves.
6. A competitor makes a move that requires a response.

The skill presents these as common causes of change, and they range from internal events, such as staffing and engineering findings, to outside signals from customers and competitors.